**`--plugin-dir` and `--plugin-url`**

`--plugin-dir` and `--plugin-url` are Claude Code flags for supplying plugins. In Claude Code 2.1.128 (May 4, 2026), `--plugin-dir` began accepting `.zip` plugin archives in addition to directories. `--plugin-url <url>` followed in Claude Code 2.1.129 (May 6, 2026); it fetches a plugin `.zip` archive from a URL for the current session.

```bash
claude --plugin-url <url>
```